**What is Anthropic's Founder's Playbook, and what does it actually cover?**

"The Founder's Playbook: Building an AI-Native Startup" is a guide that Anthropic published on claude.com. It takes the four core stages of the startup journey, which it names Idea, MVP, Launch and Scale, and remaps them for the realities of 2026. The guide examines three things across those stages. It looks at what each stage is like when AI is core to a company's technical and organizational development, it identifies the right tools for each phase, and it describes how founders who use those tools are compressing their timelines. Anthropic addresses it to readers who want to map "the shortest path between idea and exit."